Review time for influencer content at Miro fell by half, according to Nicole Judson, once scripts and captions received an automated first check against the event brief. That check covered required topics, product references, naming conventions and anything off-limits before the announcement, and she found it reliably clean on brand consistency and brief adherence. Creative calls remained hers, including authenticity to the creator's voice, whether the story landed and on-brand framing that was not stiff. Judson built the tool with Claude Cowork and called it the Influencer Content Reviewer.